Quote tables, commercial options, milestone invoices and assumptions are the pieces of a proposal that one component of a Claude marketplace plugin is meant to build. The plugin is Proposal & eSign Proposals, made by Automations.app, and among its six included components the one responsible for this work is called pricing-and-proposal-options.